**Q: I wrote a parser for `skills/list` entries in my MCP client. Do I need a second one for `skills/get` responses?**

One entry parser covers both. In SEP-2640 (the MCP Skills Extension, created 2026-04-23), the `skills/get` result holds a `skill` object that is identical in shape and meaning to an entry of `skills/list`. It has the same `uri`, `frontmatter` and `resources` fields under the same rules. The SEP's example also includes `"resultType": "complete"`, and every `resources` item has a `uri`, a `digest` and a `size`. A shortened version:

```json
{
  "jsonrpc": "2.0",
  "id": 5,
  "result": {
    "resultType": "complete",
    "skill": {
      "uri": "skill://pdf-processing/SKILL.md",
      "frontmatter": {
        "name": "pdf-processing",
        "description": "Extract, fill, and assemble PDF documents",
        "metadata": { "version": "2.1.0" }
      },
      "resources": [
        {
          "uri": "skill://pdf-processing/SKILL.md",
          "digest": "sha256:d5e6f7a8...",
          "size": 5120
        }
      ]
    }
  }
}
```